Oleg, a platform engineer, wants to launch the Claude Code process himself so that he can control how it starts, rather than leave that to the TypeScript Agent SDK.

The `spawnClaudeCodeProcess` option takes a custom spawn function. That function receives `SpawnOptions`: `command`, `args`, an optional `cwd`, `env`, and an `AbortSignal` called `signal`. The process it starts is described by the `SpawnedProcess` interface, which Node's `ChildProcess` already satisfies, so no adapter is needed for an ordinary `spawn()` call. If Oleg writes his own wrapper object, it must provide `stdin`, `stdout`, read-only `killed` and `exitCode`, `kill(signal)`, and `on`, `once` and `off` for the `"exit"` and `"error"` events.

```typescript
import { spawn } from "node:child_process";
import { query } from "@anthropic-ai/claude-agent-sdk";

for await (const message of query({
  prompt: "Hello",
  options: {
    spawnClaudeCodeProcess: ({ command, args, cwd, env, signal }) =>
      spawn(command, args, { cwd, env, signal }),
  },
})) {
  console.log(message);
}
```